Noura, a technical writer, ends each day by skimming whatever her documentation agent last worked on. She doesn't know the conversation's ID in advance, and she wants a script that won't crash in a new folder with no history.

Two TypeScript Agent SDK functions combine for this. `listSessions()` sorts past sessions newest first, so `limit: 1` returns the latest one. `getSessionMessages()` then reads that session's transcript by its ID.

```typescript
import { listSessions, getSessionMessages } from "@anthropic-ai/claude-agent-sdk";

const [latest] = await listSessions({ dir: "/path/to/project", limit: 1 });

if (latest) {
  const messages = await getSessionMessages(latest.sessionId, {
    dir: "/path/to/project",
    limit: 20
  });

  for (const msg of messages) {
    console.log(`[${msg.type}] ${msg.uuid}`);
  }
}
```

The `if (latest)` check skips the second call when no session was returned. Noura sees at most 20 messages, each printed with its role and unique identifier.